A newsroom engineer has packaged her paper's headline style rules for Claude. In the summary slot at the top of the file she first left a blank, then pasted a two-page overview wrapped in XML tags.

That slot is the `description` field in the YAML frontmatter of an Agent Skill's `SKILL.md`, and neither attempt is valid. The field must be non-empty, has a maximum of 1,024 characters, and cannot contain XML tags. It should describe both what the Skill does and when to use it:

```yaml
description: Edits headlines to match house style. Use when drafting or revising article headlines.
```

The first sentence covers the what, and the second covers the when. The description is pre-loaded at startup along with the name, and Claude uses it to choose the right Skill. The detailed rules belong in the rest of `SKILL.md`.